**Cursor pagination for an organization's API keys**

Moving through a long list of API keys in the Claude API is done by pointing at an object ID, which serves as a cursor. On the List API Keys endpoint (`GET /v1/organizations/api_keys`), the direction depends on which optional query parameter holds that ID. For the page that directly precedes the object, put the ID in `before_id`. For the page that directly follows it, use `after_id`.